A command line tool (CLI) that works when Claude Code runs on your own computer may be absent, or no longer signed in, when Claude Code works elsewhere. This can happen when the work begins on a fresh virtual machine set up with a copy of your code rather than on your machine. Claude Code calls that way of working a cloud session.